You want a server in Claude Code, but its install guide mentions only Cursor or Claude Desktop. Scan the guide for what it provides. A launch command like `npx -y <MCP_SERVER_PACKAGE>` identifies a server that runs locally, an address like `https://mcp.example.com/mcp` identifies a remote one, and a JSON block keyed `mcpServers` holds settings meant for that other client. Any one of the three can be turned into a command that Claude Code accepts, because Model Context Protocol (MCP) servers are not specific to Claude Code.